**Q: Our search team and our support team both use Claude Models on Google Cloud (Anthropic managed). My plan is one workspace per team in a shared project, then an IAM role scoped to each workspace so that they stay out of each other's resources. Will that work?**

No, because the roles aren't scoped to workspaces. IAM roles for Claude Models on Google Cloud (Anthropic managed), such as `roles/claude.user`, are granted on the Google Cloud project, and a role applies to every workspace in that project. A search engineer who holds `roles/claude.user` on the shared project holds it for the support team's workspace too. When teams need separate access, give each team its own Google Cloud project and grant each team's roles on its own project.